Industry Dynamics, the last part of the Industry Overview in the report template of the initiating-coverage skill (equity-research plugin, Anthropic's anthropics/financial-services repository), is built on a Porter's Five Forces analysis. Each force gets a rating of High, Medium or Low together with an explanation. The five are the threat of new entrants, the bargaining power of suppliers, the bargaining power of buyers, the threat of substitutes and industry rivalry. A numbered list of three key industry trends follows, each with a description and its impact.